**Q: I'd like the Claude Security plugin's patch files dropped into a folder of my choosing. I can just point `patch_artifacts.py` at any output directory, can't I?**

You can't. `patch_artifacts.py`, the script that writes patch products for the Claude Security plugin for Claude Code, refuses to write anywhere but a `patches/` directory inside a `CLAUDE-SECURITY-<timestamp>` report folder. The reason given for the restriction is that a mistaken path should never get an arbitrary directory fenced with a `.gitignore`. The plugin's patch specification says that a refusal from this script is corrected and the script rerun, never worked around, so the remedy is to supply a path of the accepted form.